A technical lead asks a new hire to design tests for the team's tool server and wants a short checklist to hand over. The MCP Server Evaluation Guide in Anthropic's mcp-builder skill offers seven tips for creating quality evaluations, the question sets that test whether a model can use an MCP server.

Think hard and plan ahead before generating tasks. Parallelize where the opportunity arises, which speeds up the process and manages context. Focus on realistic use cases that humans would actually want to accomplish. Write challenging questions that test the limits of the server's capabilities. Ensure stability by using historical data and closed concepts, meaning matters that are finished and will always return the same answer. Verify answers by solving the questions yourself with the MCP server's tools. Finally, iterate and refine based on what the process teaches.